**Design note: choosing a baseline Java SDK version for a Claude Managed Agents service**

*Context.* A team is building a service on Claude Managed Agents (sometimes shortened to CMA) with the Anthropic Java SDK. Support for Managed Agents grew over many releases in 2026, so the team needs a baseline, meaning the oldest SDK version it agrees to run.

*What arrived when.*

- Initial support for Claude Managed Agents came in 2.22.0 (2026-04-08), the release that also introduced a Bedrock Mantle client.
- Managed Agents Memory appeared as a public beta in 2.27.0 (2026-04-23). The `agent-memory-2026-07-22` beta header was added later, in 2.48.0 (2026-07-02).
- Multiagents and outcomes, webhooks and vault validation were added in 2.30.0 (2026-05-06), which also gave the client proxy authentication.
- Self-hosted sandboxes, with sandbox helpers, arrived in 2.33.0 (2026-05-19).
- Deployments and environment variable credentials arrived in 2.40.0 (2026-06-09).

*Requirements.* The first milestone uses multiagents, webhooks and a self-hosted sandbox. The second adds deployments and the `agent-memory-2026-07-22` header.

*Decision.* The first milestone alone would need 2.33.0, because self-hosted sandboxes were the latest of its three features to ship. The second needs 2.40.0 for deployments and 2.48.0 for the header. The team sets the baseline at 2.48.0 so that one version covers both milestones.

*Rejected options.* Version 2.22.0 supports Managed Agents but predates every other feature in the list above. Version 2.27.0 looked sufficient for memory, but it introduced only the public beta, and the named header shipped in July.

*Risk.* Memory entered the SDK as a public beta and the header is a beta header, so the design treats memory as a beta dependency.